**Claude Code tool output never showed up as a `tool_result`. Where did it go?**

*Our Inference hooks scanner reads `tool_result` blocks only, and it missed some output from a Claude Code session.*

With Inference hooks (Claude Enterprise only), results normally reach your AI security server as `tool_result` blocks, but Claude Code and Cowork have an exception. A result that arrives while Claude is working on something else can come in a `text` block of a `user` message, so scan those blocks too.

Timing matters as well. The tool call frame carries each call's arguments and never its result. Your server sees a result only when it is sent back to Claude in a later prompt frame. Even then, some results are replaced by a placeholder or left out.